Every morning a script at a community-moderation vendor scans the vendor's bucket for reports of possible misuse. One client, a hobby-forum network, never shows up in the results. That client also happens to be the only one that supplied its own storage and encryption key.

The reports are Safety Cases, which Enterprise Frontier Safeguards (EFS, in beta) produces when automated review finds possible misuse. On Claude Models on Google Cloud (Google managed), they normally appear in the platform's bucket under `gs://YOUR_BUCKET/review-cases/`. The destination changes when an end customer holds their own key and bucket, set on their user profile through the beta data controls API: that end customer's Safety Cases go to the end customer's bucket. A scan of the vendor's bucket says nothing about the forum network, whose cases arrive in its own bucket. The Safety Cases API isn't available on this platform.